To learn whether a hook succeeded, failed or was cancelled in a TypeScript Agent SDK app, watch the message stream for `type: "system"` with `subtype: "hook_response"`. Its `outcome` reads `"success"`, `"error"` or `"cancelled"`. The message also gives the hook's `hook_id`, `hook_name`, `hook_event`, `output`, `stdout` and `stderr`, along with `uuid` and `session_id`. An `exit_code` may be missing. This end-of-hook message is typed as `SDKHookResponseMessage`.

```typescript
import { query } from "@anthropic-ai/claude-agent-sdk";

for await (const message of query({ prompt: "Hello" })) {
  if (message.type === "system" && message.subtype === "hook_response") {
    console.log(message.hook_name, message.outcome, message.exit_code);
  }
}
```